Honeybadger is a plugin listed in the Claude marketplace, where it is presented as a way to investigate production errors, query logs, and manage dashboards and alarms from an AI assistant. According to its listing, the plugin is Honeybadger's official MCP server. The listing describes its role as giving an AI assistant the production context it needs to debug issues.